A program manager named Tomás keeps getting caught out in his weekly report. A thread says a bug was fixed, yet the ticket is still open, and he only notices after the report has gone out. His workaround is a spreadsheet in which he lines up channel discussions against tickets by hand.

That collecting and cross-checking is what a Claude Tag weekly status routine takes over. A routine is a task that Claude runs on a schedule, and this one needs Claude Tag in the team's channel with the tracker connected. Claude collects the decisions from the week's threads and the open items from the tracker, and checks the threads against the tracker. The result appears as a draft in the channel. Tomás should still open the ticket behind anything listed as open and confirm its state before forwarding the post.